A route in a Claude Enterprise MCP tunnel is how the organization's proxy forwards a request to an MCP server, and it exposes each path on its internal host and port. Require authentication on all of those paths. Where an endpoint must work without authentication, its kind decides its placement. An OAuth metadata, token, or registration endpoint can stay open on the route's port. Anything else, such as health, metrics, or an MCP server with no sign-in, belongs on a port that has no route.